Migrating old enterprise software at scale without damaging the business rules written into it is the problem that Anthropic's code modernization solution page addresses. Anthropic says leading enterprises get help with this work, assisted in scalable migration of legacy codebases while business logic integrity is maintained. The product it names for the job is Claude Code, which the page calls "the agentic modernization tool for enterprise legacy systems."